**Vertex endpoints in the Anthropic Python SDK**

The Vertex support in the Anthropic Python SDK gained its region options over three releases. Version 0.56.0 (2025-07-01) added the global region endpoint. Version 0.89.0 (2026-04-03) added the US multi-region endpoint. Version 0.94.0 (2026-04-10) added the EU region. The global endpoint came first by about nine months, and the US multi-region and EU additions followed one week apart in April 2026.